A nonprofit's chat-style viewer for Cowork sessions occasionally puts Claude's answer above the question that prompted it. The front end sorts by time before rendering, and that sort is the bug.

Transcripts from the Compliance API's local session messages endpoint (Claude Enterprise, sessions on users' machines) are reconstructed from captured Claude API calls. Every message rebuilt from the same inference call gets that call's timestamp, so a user prompt and the assistant reply after it can both show `"created_at": "2026-07-09T14:02:11Z"`. Ties like this leave a timestamp sort nothing to go on. Render the `data` array in the order returned, which is oldest first by default, and append later pages in sequence.

For list keys in the UI, use each message's `id`, for example `clsm_01J4KpLmNoPqRsTuVwXyZaBd`. It remains stable while the turn is retained.